**New projects experience: what a project is**

The new projects experience makes a Claude project a single ongoing conversation. Inside it, Claude coordinates related work and opens a thread for each task. A classic project is organized differently, as a bundle of chats. The Compliance API for Claude Enterprise organizations doesn't separate the two: its project endpoints return classic and new-experience projects together in one list, and both kinds come back with the same fields.